# How to download an Artifact's content with the Compliance API

The Claude Compliance API's Download Code Artifact Content endpoint streams an Artifact's current content as the response body. The route is `GET /v1/compliance/apps/code/artifacts/{artifact_id}/content`.

**1. Get the Artifact ID.** The path has a single parameter, the string `artifact_id`. Its value is the Artifact's tagged ID, which looks like `cart_abc123`. Store it in a shell variable named `ARTIFACT_ID`.

**2. Prepare the headers.** The endpoint takes a string header named `anthropic-version`. It also accepts a string `x-api-key` header, which is optional. The request below leaves `x-api-key` out and sends the Compliance API key as a Bearer token in the `Authorization` header.

**3. Send the request.**

```bash
curl https://api.anthropic.com/v1/compliance/apps/code/artifacts/$ARTIFACT_ID/content \
    -H 'anthropic-version: 2026-10-21' \
    -H "Authorization: Bearer $ANTHROPIC_COMPLIANCE_API_KEY"
```

**4. Add the query parameter when you need an archive.** Only one query parameter exists, the optional string `multi_file_format`, and the only value it takes is `zip`. Quote the URL so that the shell leaves the `?` alone:

```bash
curl "https://api.anthropic.com/v1/compliance/apps/code/artifacts/$ARTIFACT_ID/content?multi_file_format=zip" \
    -H 'anthropic-version: 2026-10-21' \
    -H "Authorization: Bearer $ANTHROPIC_COMPLIANCE_API_KEY"
```

**5. Confirm that the transfer finished.** The body arrives in chunks with no `Content-Length`. An error after the download begins cuts the body short even though the `200` status has already been sent, so treat a transfer that aborts before its last chunk as failed. When a `Content-MD5` header (base64) is present, check the body against it. A `404` means that the Artifact doesn't exist or that the API key cannot read it.